**When Claude is stopped from creating Google keys or tokens**

With a federated Google Cloud identity in Claude Tag, a request that would create a key, a token, or another credential can be refused deliberately. No admin action is required when the request turns out to be unnecessary for Claude's work. The refusal comes from the **Block requests that mint new credentials** checkbox, selected when the identity was connected, and Claude sees it as HTTP 403 with "request blocked: this credential has restrict_credential_minting set, so Google's credential-minting endpoints are refused".